**From single tasks to multi-step workflows**

Anthropic's 2026 State of AI Agents Report opens its chapter "The current landscape" by asking how organizations deploy AI agents. It separates agents that perform a single-step task from agents that carry a workflow through several stages. More than half of organizations (57%) used agents for multi-step workflows, while 10% used agents that perform only single-step tasks.

The 57% is an aggregate of three groups that differ in reach and independence. The largest, at 29% of organizations, ran multi-step workflows within a single department. Another 16% had extended them across functions or to end-to-end processes that span multiple teams or business functions. The remaining 12% had agents operating autonomously on complex tasks with limited human oversight.

Company size mattered. Enterprises led in multi-step workflows at 62%, ahead of mid-market companies at 55% and startups and small and mid-sized businesses (SMBs) at 53%. The same order held in the two more advanced groups. Cross-functional or end-to-end agents were in use at 20% of enterprises, 15% of mid-market companies and 13% of startups and SMBs. For autonomous agents with limited oversight, the figures were 15%, 12% and 8%.

The report describes this movement as a shift from task automation to process orchestration, and argues that the latter is a fundamentally different use case with a different value proposition. In its view, organizations that master multi-stage and cross-functional deployments can gain advantages in speed, consistency and scale that simple automation can't.